**Worked Example: Sizing Up a Keyword with Ubersuggest in Claude**

Suppose the owner of a small coffee blog is considering an article on cold brew and has the Ubersuggest plugin from the Claude marketplace connected to an Ubersuggest account. The plugin's listing says that questions can be asked in plain language and are answered with real search data from the dataset behind ubersuggest.com, with no dashboard to open and no file to export.

**Step 1: Measure the keyword.** The owner asks, "What is the search volume and difficulty for 'cold brew coffee'?" The plugin's keyword research covers search volume, CPC (cost per click), SEO difficulty and paid difficulty. It also offers related keyword suggestions, Google autocomplete ideas, search intent and content ideas. The keyword tools include `keyword_metrics`, `keyword_overview`, `keyword_suggestions`, `google_suggestions` and `content_ideas`.

**Step 2: See who ranks.** The next question is, "Which pages rank for that keyword?" This is SERP analysis, where SERP stands for search engine results page. The plugin shows who ranks for a keyword, together with page-level metrics and an estimated click distribution. A tool named `estimate_serp_clicks` is in the plugin's tool list.

**Step 3: Study a ranking site.** Picking one site from those results, the owner asks for a picture of the whole domain. Domain analysis gives traffic estimates, domain authority, organic and paid ranking keywords, top pages, top countries and estimated traffic value. The related tools include `domain_overview`, `domain_keywords`, `domain_top_pages` and `domain_top_countries`.

The click distribution, traffic figures and traffic value in steps 2 and 3 are estimates, as the listing labels them.